Reading and writing are tracked as separate sharing axes for Claude artifacts in the Compliance API feed at GET `/v1/compliance/activities`. The write axis can be `owner`, `users` or `org`, while the read axis adds `public`, meaning anyone on the internet. On a `claude_artifact_sharing_updated` activity, a read change such as `org` to `public` is visible by comparing `previous_mode` with `new_mode`, and a write change by comparing `previous_write_mode` with `new_write_mode`.